The session agent "no longer available" warning in Claude Code returns every time you resume the session until you fix the cause, because Claude Code doesn't save the fallback to default tools into the session. Two cases never show it. The built-in `claude` agent doesn't trigger it, since falling back to the default toolset changes nothing for that agent. Sessions run with `--input-format stream-json` don't display it either, because the Agent SDK supplies agents after startup.